**Better hooks when Claude writes them**

Writing a Claude Code hook involves an event, that event's input fields and an exit code. To improve the hooks that Claude writes on a user's behalf, the January 5, 2027 release (version 2.1.359) put all three in one place: every hook event, its input fields and the effect of each exit code were added to what `/update-config` lists.